SMS, call transfers, bookings, custom API calls and data extraction are the five action types that a user can manage for an AI voice agent from a chat assistant. The agents in question make and take phone calls and are built on Synthflow. Management of these actions comes through the Synthflow connector, whose Claude marketplace listing names all five.